**We like how Claude Opus 5.5 writes. Will prose quality drop if we move our reporting agent to Claude Fable 5.2?**

Early feedback suggests it won't. Testers found Claude Fable 5.2's writing similar in clarity to Claude Opus 5.5's, and they rated it above Claude Fable 5.1's. For final reports after long tasks, Anthropic also offers a system prompt block titled "Communicating clearly", which asks the model to write for an intelligent but low-context reader. In Anthropic's testing on agentic tasks, that text made Claude Fable 5.2's final reports less dense and cut the number of semicolons. On workflow automation tasks, it also shortened sentences.